**Q: I work in global health, so neither "how much did we learn" nor "how many labs will use it" fits what I do. Does Anthropic's bio-research plugin have a way to evaluate work like mine?**

Yes. Its Optimization Function Selection skill includes a Typical Invention/Application framework, with the axes "How much good?" × "For how many people?" The skill calls it useful for translational work, frugal science and global health.

Its examples are the Foldscope, a paper microscope accessible to millions of students globally; neglected tropical disease interventions, measured in quality-adjusted life years per $100; and medical devices, measured by the number of patients who can access treatment.

The key questions are what problem is solved, how many people have it, how much better their lives become, and the cost per person helped.